Raj, a data analyst, has been asked to prepare for a claims screening next week. He wants to know exactly what to gather beforehand so that the session doesn't stall in its first five minutes.

The fraud-detection skill in Anthropic's anthropics/healthcare repository takes three inputs. The first is the payer's claims in a file named `corpus.duckdb`, which follows a canonical 6-table schema defined in `claims-schema.sql`; the skill says that without it nothing else matters. The second is the quarter, written like `2026q3`, which selects the NCCI/PFS rule set that findings are cited against. The third is the line of business, either `medicare` or `medicaid`. Raj can compare his data with `claims-schema.sql`, settle on a quarter with his team, and note which of the two programs the claims belong to.